**Post-install review: was the provisioning credential withdrawn?**

A reviewer looking over a fresh MCP tunnel deployment on Claude Platform (research preview) might ask who withdrew the credential used while `docker compose run --rm setup` provisioned the tunnel. Nobody needs to. That credential lapses automatically, after 1 hour by default, so a completed run of the setup component calls for no revocation. This behavior belongs to the short-lived tokens of Workload Identity Federation, the mechanism that the programmatic access flow uses.